Two weeks after rolling back an upgrade, the operator of a podcast transcript editor notices that free disk space keeps shrinking. The product runs on self-hosted Claude Managed Agents, and traffic hasn't grown.

One thing to check is idle cleanup, which deletes a session's `/workspace` files once the session has been idle for a set time. Every rollback turns it off, through `dispatcher.retentionDays` set to `0` on Kubernetes or `CMA_SANDBOX_WORKSPACE_KEEP=0` on Docker Compose. With it off, idle sessions keep their files, so disk space has to be watched.

Low space doesn't change when cleanup can return. It stays off while the deployment runs 0.17.x or earlier, and after a database restore it stays off until the usual idle limit has passed. Until neither condition applies, the operator monitors the disk.